**Authorization imports in the MCP Python SDK**

`MCPServer`, `AccessToken`, `TokenVerifier`, and `AuthSettings` are the four SDK names that a token-validating server imports from the Model Context Protocol (MCP) Python SDK. `MCPServer` lives in `mcp.server` and is the server itself. `TokenVerifier` is the class to subclass for checking tokens, and `AccessToken` is what a successful check returns; both are in `mcp.server.auth.provider`. `AuthSettings`, from `mcp.server.auth.settings`, holds the issuer, the server URL, and the required scopes.

```python
from mcp.server import MCPServer
from mcp.server.auth.provider import AccessToken, TokenVerifier
from mcp.server.auth.settings import AuthSettings
```